The `k12-lesson-plan-creation` skill in Anthropic's k12-teacher-skills repository begins its Science sequence by resolving the standard in the Learning Commons Knowledge Graph with `academicSubject="Science"`. When a code is provided, the search looks like this:

```
find_standard_statement(code=<code>, academicSubject="Science")
```

The code is an NGSS (Next Generation Science Standards) Performance Expectation, for example `MS-LS2-3`, `3-LS1-1` or `HS-PS1-1`. Claude is told to use the verbatim statement text exactly as written in Section 1 of the lesson plan.